**Officially requesting documents or information from Anthropic**

When a regulator or government authority formally asks Anthropic for documentation or information, the request travels by email. The right destination is the mailbox that Anthropic calls its Designated Point of Contact for Authorities and Regulators, whose address is published in the Claude Help Center. This route covers official requests from government bodies and regulators. Questions from anyone else are directed to other Anthropic mechanisms.